Halfway through handling a request, Diego's server realizes that it cannot finish without asking the user a question. His workaround is to fail with an error message that contains the question, which clients simply show as a failure.

The Multi Round-Trip part of the Model Context Protocol (MCP) 2026-07-28 schema covers this case with three types:

- `InputRequiredResult` is what the server sends to say that it needs additional input before it can complete the request.
- `InputRequests` is a map of server-initiated requests that the client must fulfill, under keys the server assigns.
- `InputResponses` is a map of the client's responses to those requests, under the same keys.

Diego replaces his error with an `InputRequiredResult` whose `inputRequests` field holds the question, for example an `elicitation/create` request. The client's answer takes the form of `InputResponses`.